**Worked example: folding a small team's group into a larger one**

The Mobile team is joining Engineering, and a Claude Enterprise (claude.ai) administrator wants one group instead of two. Both groups were created directly (`source_type: "direct"`). An identity-provider-owned `scim` group would answer these writes with 400. The script uses the Anthropic Python SDK, whose beta namespace holds `client.beta.organization.rbac_groups` (`retrieve`, `create`, `update`, `delete`) and its `members` resource (`list`, `add`, `remove`). The Enterprise Admin API key carries `write:rbac_groups`.

**Step 1: move the current staff.** In this script, `mobile_group_id` holds the old group's ID.

```python
client = anthropic.Anthropic()
engineering_group_id = "rbac_group_01UvWxYzAbCdEfGhIjKlMn"
user_id = "user_01AbCdEfGhIjKlMnOpQrSt"

client.beta.organization.rbac_groups.members.add(engineering_group_id, user_id=user_id)
client.beta.organization.rbac_groups.members.remove(user_id, rbac_group_id=mobile_group_id)
```

The leading argument differs between the two lines: `add` starts with the group, and `remove` starts with the user.

**Step 2: handle next week's hire.** She belongs to none of the enterprise's organizations yet, and adding a non-member to a group returns 404. The administrator lists the Engineering group in `rbac_group_ids` when creating her invite, and she is assigned to it on acceptance. Creating that invite requires `write:members` as well as `write:rbac_groups`.

**Step 3: delete the old group.**

```python
deleted_group = client.beta.organization.rbac_groups.delete(mobile_group_id)
print(deleted_group.id)
```

The response pairs the `id` with `type: "rbac_group_deleted"`. Anyone still in the Mobile group at that moment stays in their organization, loses the permissions that came from the group's attached roles, and is no longer subject to its group spend limit, if one was set.